**Will rerunning MCP tunnel setup with my new setup token overwrite the CA in our Docker Compose deployment? How do I know it worked?**

The setup component of a Claude Enterprise MCP tunnel writes its certificate authority (CA) and the proxy's server certificate to `data/`, and it keeps a CA that it finds there. With a setup token for the correct tunnel, run this from the deployment directory immediately after removing the stored domain, and paste the token at the prompt:

```bash
(
  printf 'Setup token: '; read -rs API_TOKEN; echo
  export API_TOKEN
  docker compose run --rm -T -e API_TOKEN setup </dev/null
)
```

A successful log ends with `init completed successfully`. On a research preview tunnel in claude.ai, use this only on release 3.0.0 or later.